The Claude Academy course "AI Fluency for Scientists" (beta) lists three things that learners can do by the end. They can get help analyzing sensitive data without sharing the data itself. They can ask for answers that are checkable, with the code, the assumptions and the sources shown. They can also hand off a whole workflow to AI and then test whether the result can be trusted.